A genealogy research agent can launch helper agents to chase records. Since it moved to Claude Opus 5, even a request to confirm one birth year spawns helpers, and both the wait and the bill have grown.

These helpers are subagents, and Claude Opus 5 delegates to them more readily than prior models. Delegation pays off for genuinely independent, sizeable tracks of work, such as tracing several unrelated family lines. Applied to small tasks, it multiplies cost and time.

A harness that supports subagents can control this in two ways. One is explicit guidance in the prompt on which scenarios warrant delegation. The other is deterministic caps on how many agents can be launched. For the genealogy tool, the developer could write a rule reserving delegation for large independent searches, or set a hard limit on launches in the harness.